An administrator at a logistics firm switched Auto mode off for every Claude Desktop user by setting `autoModeEnabled` to `false`. She assumes that no automated review of commands happens any more, and she is writing that into the internal user guide.

That sentence would be wrong for Claude Desktop 19.28495.1 or later with the Claude API as the inference provider (`inferenceProvider` set to `anthropic`). A session in the Claude tab in **Manual** mode asks the Claude API to review Claude's shell commands and the sub-agents that Claude starts, even where `autoModeEnabled` is `false`. The review also covers a scheduled task's runs and any chat where advanced file analysis is on.

Her guide should also say that each request of such a session describes the session, with details such as folder paths and a user name. No Claude Desktop setting turns this review off.